Because agents carry a real cost, a team choosing what to automate should weigh value against that cost, select tractable problems where time is genuinely saved or automation is created, and be ready to decide that some task does not justify an agent at all. This guidance appears among the best practices for deploying a fleet of Claude Managed Agents in Anthropic's August 2026 story on ABC Legal, where it is attributed to the company's CTO, Brandon Fuller.